**A few edits between OpenAI code and an Anthropic model**

Evaluating an Anthropic model does not require rewriting a program that already uses an official OpenAI SDK, because a small number of code changes is enough. The Claude API feature behind this is OpenAI SDK compatibility, and it is marked stable. A developer can expect that Anthropic means to keep it working in full with no breaking changes, while treating the native Claude API's reliability and effectiveness as the higher priority.